A researcher's Model Context Protocol (MCP) server exposes project documents, and she wants Claude to summarize one. So far she has been pulling the text out by hand and gluing it into a prompt string.

In the Anthropic Python SDK, `mcp_resource_to_content` converts an MCP resource into something she can place in a user message's `content` list, next to her instruction. It requires `pip install anthropic[mcp]` and Python 3.10+. Below, `client` is an `AsyncAnthropic` client and `mcp_client` is an initialized MCP `ClientSession`:

```py
from anthropic.lib.tools.mcp import mcp_resource_to_content

resource = await mcp_client.read_resource(uri="file:///path/to/doc.txt")
response = await client.beta.messages.create(
    model="claude-sonnet-5-6",
    max_tokens=1024,
    messages=[{
        "role": "user",
        "content": [
            mcp_resource_to_content(resource),
            {"type": "text", "text": "Summarize this document"},
        ],
    }],
)
```

If a value can't be converted to a format that the Claude API supports, such as audio content or an unsupported MIME type, the conversion raises `UnsupportedMCPValueError`.